Pilots that failed to turn into value left many C-level executives anxious coming out of 2025, sometimes because large AI deals arrived with no execution plan or transformation roadmap attached. One diagnosis held that change management, rather than technology, limits AI at scale, summed up as "AI moves at the speed of culture." It came from Quantium executive Justin Spratt in a Q&A with Anthropic. He said this was why Quantium adopted Claude internally first and why leadership role-modeling and training sit at the centre of its work with clients.